Health plans and providers offer their members digital tools such as benefits navigation, care programs and member apps, and these tools run on protected health information. One company that builds them is League, a medium-sized North American healthcare business profiled in an Anthropic case study on Claude Enterprise. At the time of that case study, League had been building consumer health experiences of this kind for almost 12 years.